"Which endpoint kicks off the parallel job?" asks an engineer building a grant application screener, who also wants a permission rule to gate the launch.

With dynamic workflows in Claude Managed Agents (beta), no such call exists. A workflow run is a program, written by the agent, that the server runs in the background with many agents. The engineer describes the work in a `user.message`, and the agent decides whether to start a run and when.

That decision can be steered by guidance in the `user.message` or in the system prompt:

```text
When you're asked to screen more than a few applications, start a workflow run that reads them in parallel. Screen one or two yourself, without a run.
```

Permission policies won't gate the launch. They govern the tools that a run's agents call, not the start of the run. The `multiagent_20261001` type that provides dynamic workflows is unavailable on Amazon Bedrock.